**I'm thinking about installing the security-guidance plugin in Claude Code, but I really don't want to sit waiting for a scan every time Claude answers. Will it slow the replies down? And where would I even see the results?**

Replies are not held up. The plugin's end-of-turn review, which examines the git diff of whatever changed during one round of Claude working and replying, runs in the background. You get Claude's answer first.

When the review turns up a problem, Claude is re-prompted with the findings and deals with them as a follow-up. The finding and Claude's resolution both appear directly in your session. This review diffs against git state, so it runs only when you work inside a git repository.